**The destination check in use-case-triage**

The destination check is a step that the `use-case-triage` skill in Anthropic's `privacy-legal` plugin (anthropics/claude-for-legal) tells Claude to run before producing output. If the user has named a destination, such as a channel, a distribution list, a counterparty or "everyone", Claude asks whether it is inside the privilege circle, meaning the recipients who can get the output without waiving protection. According to the skill, public channels, company-wide lists, counterparty or opposing counsel, vendors, and clients (for work product) waive the protection.